Scope expansion is a behavior of Claude Opus 5 in which the model adds steps that nobody requested or applies its own judgment about what the task should be. For narrow tasks, the prompt should constrain scope explicitly:

```text
Deliver what was asked, at the scope intended. Make routine judgment calls yourself, and check in only when different readings of the request would lead to materially different work. If the request seems mistaken or a better approach exists, say so in a sentence and continue with the task as asked rather than quietly narrowing, widening, or transforming it. Finish the whole task, and stop short of actions that are clearly beyond what was asked.
```